`starting_at` and `ending_at` set the time range of a query to the legacy Cost API, part of the Usage and Cost API for Claude Console organizations. They go in the query string of `https://api.anthropic.com/v1/organizations/cost_report`, alongside the `anthropic-version` header and an Admin API key in `x-api-key`. Supplying `group_by[]` twice groups results by both dimensions at once:

```bash
curl "https://api.anthropic.com/v1/organizations/cost_report?\
starting_at=2025-01-01T00:00:00Z&\
ending_at=2025-01-31T00:00:00Z&\
group_by[]=workspace_id&\
group_by[]=description" \
  -H "anthropic-version: 2026-10-21" \
  -H "x-api-key: $ANTHROPIC_ADMIN_KEY"
```